**Campaigns and journeys in the Attentive plugin: a comparison**

The Attentive MCP server, which connects an Attentive account to Claude and other AI assistants, lists campaigns and journeys as separate features. They differ in how they begin, what is edited and how they are controlled.

| | Campaigns | Journeys |
|---|---|---|
| Starting point | Create a campaign and message groups | Build an automated journey from a template or a supported trigger |
| What users edit | SMS, RCS, push and email content | Steps and branches |
| Control actions | Schedule, pause or resume sends | Publish, pause or archive |
| Performance | Queryable through reporting | Queryable through reporting |

Pausing is the one control action named for both. A campaign's sends are scheduled and can be resumed, whereas a journey is published and can later be archived.

Journeys are automated flows, and the tools for them cover the whole journey as well as its individual nodes. At the level of the journey, the server's tools include `create_journey`, `create_journey_draft`, `get_journey`, `archive_journey` and `delete_journey`. For individual nodes there are `add_journey_node` and `delete_journey_node`.

Reporting spans both kinds of program. A user can query the performance of either a campaign or a journey, using whichever metrics are available for that Attentive account.